After finishing a practice essay, a parent studying during nap time has ten minutes and one question: would this have passed, and what needs work? The bar-prep-questions skill in Anthropic's claude-for-legal law-student plugin gives Claude a fixed feedback template. It counts spotted issues, lists missed ones, rates each issue's rule statement, comments on analysis and organization, and ends with one of three verdicts plus what to fix:

```markdown
## Essay feedback

**Issues spotted:** [X] of [Y]
**Missed:** [list — these are points left on the table]

**Rule statements:** [Accurate / close / wrong — for each issue]

**Analysis:** [Did they actually apply, or just list rule + facts?]

**Organization:** [Clear or muddled]

**If this were graded:** [Pass / borderline / not yet — with what to fix]
```